**Recognizing a Telegram bot token**

Digits first, then a colon, then a long string of characters: text shaped like `123456789:AAH...` matches the form of a Telegram bot token. The Telegram plugin for Claude Code, published in Anthropic's claude-plugins-official repository, describes tokens this way in its `/telegram:configure` skill, which takes the token as its argument and saves it. When copying one, the number and colon at the front belong with the rest. Tokens of this shape are issued on Telegram by BotFather.